Saoirse maintains seven small Claude Code plugins in one repository folder, and her launch command has grown into a long line that names each one separately.

In Claude Code v2.1.265 or later, the `--plugin-dir` flag, which loads plugins for one session, can point to a folder that holds several plugins:

```bash
claude --plugin-dir ./plugins
```

Claude Code treats the path as a folder of plugins if it has no `.claude-plugin/` directory and no plugin components at its top level. Saoirse therefore checks that `./plugins` doesn't itself contain components such as a `skills/` directory. Each immediate subfolder with a `.claude-plugin/plugin.json` manifest and no leading `.` in its name then loads as a separate plugin. One extension arrived with v2.1.281: the folder may keep a `.claude-plugin/marketplace.json`, provided that directory holds no `plugin.json`.